**Q: Does a declined approval always appear as a failed tool call in Claude for M365 telemetry?**

Not always; it depends on the tool. For a tool recorded with `tool.accept_decision` `deferred`, such as `execute_office_js`, declining an approval card during the run usually ends the `agent.tool_execution` span with `tool.success` `false` and `tool.error_type` `user_rejected`.

Some `auto_accept` tools can also ask during the run. Two examples are `update_instructions`, which changes the user's saved instructions, and `update_setting`, which changes a setting such as web search. When the user declines one of those changes, the span still carries `tool.success` `true`, and the outcome is in `tool.output`. A query on `user_rejected` alone misses those refusals.

Both cases apply to custom OpenTelemetry collectors, available for Claude Enterprise and direct-provider deployments (Bedrock, Vertex AI, Foundry, or an LLM gateway).